**Q: One of our users wants to disconnect our app from their Claude account themselves. Where do I tell them to click?**

Send them to claude.ai, then **Settings > Account**, and have them unlink your app under **External apps you signed in to with Claude**. That ends their sign-in connection, the lasting link that Sign in with Claude (currently in beta) creates when a user signs in to your app and approves offline access.

After the unlink, their refresh token stops working at once, and the access token stops within a few minutes. An ID token already issued stays valid until it expires, 10 minutes after issue. An unlink can't be undone: to link again, the user signs in and approves offline access, which makes a new connection.